When a drawing's revision differs from the one in the ERP item master, deciding which is right is a controlled-document question that belongs to its owner. Claude is therefore instructed to leave the mismatch unresolved, halt the work instead of issuing a warning, and report each revision along with where it came from. The revision it compares is the one in the title block, not the one in the filename. This check on the drawing and specification is the second workflow step of `supplier-quote-request`, a skill in Anthropic's Claude for Manufacturing plugin.